The 4D AI Fluency framework, used in Claude Academy's AI Fluency courses, has four parts: delegation, description, discernment, and diligence. AI Fluency for educators applies the framework to course design, learning materials, and teaching practice. AI Fluency for students applies it to student life. Both courses are "Start here" entries in the Claude for higher education collection.